# Self-test: reading raw-schema replies from Claude in three SDKs

These questions concern structured outputs, the Claude API feature that makes a response follow a JSON schema, when the schema is sent as plain JSON from PHP, Ruby or Rust. Answers follow each question.

**1. Which of the three languages gets parsed data without searching the content blocks?**

Rust. It calls `response.parse_output()` on the response itself. PHP and Ruby code first find the text block and then decode its text, with `json_decode()` and `JSON.parse` respectively.

**2. Complete the Ruby code that produces a hash from `response`. What kind of keys does it have?**

```ruby
text = response.content.find { it.type == :text }.text
contact = JSON.parse(text)
```

The keys are strings. A boolean field appears as `"demo_requested" => true`, so the lookup is `contact["demo_requested"]`.

**3. What does this PHP code do when `$message->content` has no text block?**

```php
$textBlock = array_find($message->content, static fn ($block): bool => $block instanceof \Anthropic\Messages\TextBlock)
    ?? throw new \RuntimeException('Expected a text block in the response.');
$contact = json_decode($textBlock->text, associative: true);
```

It throws the `RuntimeException` and never reaches `json_decode()`. When a `TextBlock` is found, `associative: true` yields a PHP array.

**4. Match each way of selecting `claude-opus-5-6` to its SDK.**

| Expression | SDK |
|---|---|
| `Model::ClaudeOpus5_6` | Rust |
| `'claude-opus-5-6'` | PHP |
| `Anthropic::Model::CLAUDE_OPUS_5_6` | Ruby |

**5. True or false: in Ruby, the structured result is already a hash when it arrives in the content block.**

False. With a raw schema it arrives as JSON text, and `JSON.parse` performs the conversion.